**Checking the outcome before building refusal handling**

Before writing refusal handling for the Claude API, a developer may want to see what a given approach actually produces. Worked cases exist for resending a refused request to a second model in client code, for streaming while the server falls back to another model, for recovering after a credit token is rejected, and for resubmitting refused batch requests. Each case shows a sample and the result it yields. Together they make up Claude Platform's refusals and fallback examples.